Only the organization and websites available to the authenticated AthenaHQ account can be reached when a user works with AthenaHQ data from Claude. Authentication happens either through AthenaHQ OAuth or with an API key. These access rules apply to the AthenaHQ plugin in the Claude marketplace, which is used to analyze and improve a brand's AI visibility.